Which upgrade instructions apply to an Anthropic Python SDK project depends on the target version. A developer heading to version 2 of the SDK follows the migration guide published in the Claude API docs. A developer making the earlier move, from a `0.x` release to v1, uses the migration guide in the `anthropic-sdk-python` repository, where the v1 breaking changes are described.